Under self-hosted Claude Managed Agents, the entire Managed Agents (beta) service is run by you, where a self-hosted sandbox covers only the workspace in which tools execute. Agents, sessions, and session history are stored on your own infrastructure. Data still flows outward, though: by default, each model request sends Anthropic the conversation history and tool results. Access is obtained by contacting your Anthropic account team.